A dental supply distributor swapped out its payment provider token last month, storing the new one in place of the old in the vault that its agents use. Today it restores an older database backup of self-hosted Claude Managed Agents, and the developer expects the previous token to be gone for good.

The restored database holds the secrets that existed when the backup was taken, including that earlier token, and the server can use them as soon as it starts. For any vault credential that was replaced or removed since the backup, the earlier credential should be revoked at the service that issued it. Here that means revoking the old token at the payment provider. The developer does this after swapping the databases and before starting the old server, and repeats it for each vault credential that changed since the backup, on Kubernetes or Docker Compose alike.